"Deploying Claude across the legal industry" is an article that Anthropic published on May 15, 2026. It introduced a practical deployment guide written to help legal industry leaders chart their rollout of Claude. The article describes how legal professionals were using Claude to accelerate their most tedious workflows, and it previews the guide's coverage of when to use which product, new connectors, practice-area plugins, and a three-phase adoption roadmap.